Two weeks before kickoff, Hannah realizes that her nonprofit's Claude Enterprise decisions live in chat threads and her own memory. Nobody can say who agreed to what, and she has nothing to show department heads.

The Claude Academy course "Deploying Claude Enterprise with Confidence" gives her a place for this. Lesson 1 introduces a work-along companion, which the learner fills in lesson by lesson. It records what was decided and who owns each decision. By the end, the companion becomes the rollout plan that the learner keeps. Hannah would fill it in as she works through Structure & Identity, Access, Governance, Spend, and Visibility, and then walk her stakeholders through the finished plan at kickoff.